**Template: a one-page team policy for Agent Skills**

Agent Skills add instructions and code to what Claude works with. Adapt the rules below for a team that runs them on Claude Models on Google Cloud (Anthropic managed).

**Rule 1. Sources.** We use Skills that we wrote ourselves or obtained from Anthropic. Those are the trusted sources.

**Rule 2. Exceptions.** A Skill from an untrusted or unknown source is handled with extreme caution and is not used until its audit is complete.

**Rule 3. Audit scope.** The reviewer opens all bundled files: `SKILL.md`, scripts, images and any other resources. The reviewer records any unexpected network call, any unusual file access pattern and any operation that doesn't match what the Skill claims to do.

**Rule 4. Production.** Adding a Skill is treated as installing software. Reviewers take extra care when the target is a production system with access to sensitive data or critical operations.

**Rule 5. Access.** We do not count workspaces as access boundaries for Skills. Each Skill belongs to a single workspace, but an IAM role applies to all workspaces in the Google Cloud project, so the right to read, use or manage Skills spans them. Groups that need separate access get separate projects.

**Rule 6. Retention.** Our records describe Agent Skills accurately: the feature falls outside zero data retention (ZDR) arrangements. Skill definitions and execution data are kept under Anthropic's standard data retention policy.

**Sign-off.** Skill name, origin, reviewer, files reviewed, Google Cloud project, date.